**Approving the schedule before assets are made**

An owner gets to review and adjust the posting schedule before any Canva work starts in the boutique example from Anthropic's small-business plugin. Each planned post appears as a row giving its date, channel, theme, asset type and caption angle. When the owner asks to shift a Jun 11 post to Jun 12 because of a sale post planned for that day, Claude applies the change and only then moves on to Stage 2. This approval step is Stage 1 of the canva-creator skill's worked example.